`mcp__claude-platform-docs__search_docs` shows how ownership of a docs tool is read in Claude Code: the full name begins with `mcp__`, followed by the server name. The server name is the part that counts. A tool belongs to the Claude Platform docs MCP server only when its server's name contains `claude-platform`. Any other server's `search_docs` tool is not one of this server's tools, despite the matching tool name.